**TestDino as a Claude Code plugin**

TestDino ships as a Claude Code plugin. Installing it takes two commands, the first adding the TestDino marketplace and the second installing the plugin from it:

```text
/plugin marketplace add testdino-hq/TestDino-Plugins
/plugin install testdino@testdino-plugins
```

The install loads the TestDino skills together with the remote MCP server. The TestDino tools become available once the user starts a new chat and signs in when prompted.